**Why Claude replied in Slack without being tagged**

A channel member may see Claude respond to a message nobody tagged it in. In a Slack channel that has Claude Tag added, this is expected in two cases: Claude decided the untagged message warranted a reply, or the message was a reply inside a thread that was already active, which Claude follows. Untagged messages outside such threads get an answer only at Claude's judgment. A member who needs a response for certain should @-mention Claude, since the mention is what guarantees one.